**One blended accuracy figure hides a lot. Which checks tell me whether Claude routes tickets equally well for all the populations we serve?**

Two criteria cover it. Multilingual handling measures routing accuracy separately for each language and aims for no more than a 5–10 percent drop in accuracy for non-primary languages. Bias mitigation looks at fairness across customer demographics: audit routing decisions regularly for potential bias, and aim for accuracy that stays within 2–3 percent across all customer groups. The tolerances differ, with languages allowed a wider gap than customer groups. The bias audits are meant to recur, so schedule them rather than running one before your Claude ticket router launches and stopping there.